An online print shop has an agent with a tool that renders a photo book, which takes a while. The developer wants customers to keep asking questions during rendering, and she goes looking for a flag to add to the tool's schema that marks it as long-running.

No such edit is needed. Async tools in Claude Managed Agents (beta), which let a client run a slow custom tool in the background while messaging the agent, require no change to a tool's definition. The tool keeps its usual four fields: `"type": "custom"`, `name`, `description` and `input_schema`.

```python
{
    "type": "custom",
    "name": "render_book",
    "description": "Render a photo book",
    "input_schema": {
        "type": "object",
        "properties": {"book": {"type": "string", "description": "Book name"}},
        "required": ["book"],
    },
}
```

The switch is on the session: she creates the session for that agent with async tools turned on.